**Ctrl+T in Claude Code: sometimes nothing happens, sometimes I only get five items. Broken?**

Both behaviors are expected. `Ctrl+T` shows or hides the task list, Claude's to-do checklist for multi-step work, in sessions that have the task-tracking tools. If Claude hasn't written any checklist items so far, there is nothing to draw, so pressing the shortcut changes nothing on screen. When items do exist, the view displays at most five of them at once.

For the full list, or to empty it, tell Claude in plain words at the prompt:

```
show me all tasks
```

```
clear all tasks
```

If you were hoping to see running shells and subagents, that is a separate view opened with `/tasks`.